**IT operations that wipe Claude Office add-in data**

Several routine IT actions clear the browser profile where the Claude Office add-in keeps its data: cleaning up roaming profiles, FSLogix cleanup, and applying Edge policies such as `ClearBrowsingDataOnExit`. Reimaging a computer, rebuilding it or passing it to another person puts the same data at risk on both Windows and macOS, and Anthropic has no means of restoring it. Ahead of any of these, take a copy by following the `export-data` command in the `claude-for-msft-365-install` plugin.